`client.beta.messages.toolRunner` with `stream: true`, the beta tool runner of the Claude TypeScript SDK, reacts in two ways to bad tool input. Input that parses but is malformed, with a missing or mistyped field, fails the Zod validation of a `betaZodTool` tool, and `run` is not called on it. That check does not exist for `betaTool()` tools. JSON that cannot be parsed at all rejects the `for await` loop, so the loop needs a `try`/`catch`.

```typescript
try {
  for await (const messageStream of runner) {
    await messageStream.finalMessage();
  }
} catch (err) {
  // unparseable tool-input JSON ends up here
}
```